**Q: We were approved for Zero Data Retention on the Claude API, so I'm assuming that carries over to Claude Science. Does it?**

It does not. Zero Data Retention (ZDR) does not apply to Claude Science, because Claude Science is a stateful product: its sessions, artifacts, and provenance bundles require storage in order to function.

ZDR is available on the Claude Platform (API) and Claude Code for approved customers, which is where an approval like yours fits. Separately from ZDR, Claude Team and Enterprise plans support custom data retention.